The Zoom Plugin for Claude still does five kinds of work without connectors, meaning without its bundled MCP servers. It can choose the right Zoom surface for a new integration and plan SDK, REST API, webhook, OAuth, and MCP implementations. It can compare Meeting SDK vs Video SDK vs Zoom Apps vs REST API, and debug architecture, auth, event-delivery, and integration mistakes. The Zoom reference library bundled in `skills/` also remains usable.